**`onFailure` on hook matchers (Claude Agent SDK for TypeScript)**

`onFailure` is a field on a hook matcher, added to the Claude Agent SDK for TypeScript in version 0.3.317. When it is set to `"block"`, the action is blocked if the hook throws or returns invalid output. In the matcher below, `myHook` stands for the app's own hook callback:

```ts
{ hooks: [myHook], onFailure: "block" }
```

Version 0.3.317 also added a warning message that appears in the stream when a hook callback fails.